**Q: Our audit log for Claude's desktop actions now shows an empty "action" column. All we did was adopt the newer computer use tool. Where did the value go?**

It moved to a different field. With the earlier `computer_20251124` tool, the requested action sits in `input.action`, which is probably what your logger reads. With the computer toolset, `computer_toolset_20260801`, each action is its own member tool. Claude's `tool_use` block carries that member in `name`, for example `left_click`, `type`, `screenshot` or `zoom`, together with `"toolset_name": "computer"`. So log `name` for blocks whose `toolset_name` is `"computer"`, and keep reading `input.action` only for traffic that still uses `computer_20251124`. A request uses one form or the other, never both.